Description alone does not satisfy the bar set for Claude's company research document, which asks for substantive analysis supported by concrete examples, quantitative data and citations throughout. Key insights come first, generic statements are avoided, and the tone stays professional and analytical. Objectivity and balance are expected, and no section may fall short of its minimum word count. These expectations are the content and writing quality standards of Task 1 in the initiating-coverage skill, found in Anthropic's financial-services GitHub repository.